**Q: Our CI runner defines both `ANTHROPIC_API_KEY` and `ANTHROPIC_AUTH_TOKEN`. If one is bad, the Claude SDK falls back to the other, right?**

Don't count on that. When both environment variables are set, the API key wins over the token. A stale value in `ANTHROPIC_API_KEY` therefore produces a 401 `authentication_error` from the Claude API even when `ANTHROPIC_AUTH_TOKEN` holds a valid token. Some older major versions of the SDKs send both headers.

Decide which credential the job should use and unset the other variable. To authenticate with the token:

```bash
unset ANTHROPIC_API_KEY
```

If the API key is the intended credential, make sure it is current and remove the token instead:

```bash
unset ANTHROPIC_AUTH_TOKEN
```